**New to this. Do I have to type in the Claude models for Bedrock myself, or does Claude Desktop find them?**

It depends on the credential type. In Claude Desktop on 3P with Amazon Bedrock, the key `inferenceModels` takes a list of Amazon Bedrock inference-profile IDs, such as `us.anthropic.claude-sonnet-5`.

With a bearer token, or a credential helper (an executable that prints a Bedrock bearer token at runtime), you can leave `inferenceModels` unset and the app auto-discovers the available Claude models from your account. With the other credential types, which are identity provider sign-in, in-app AWS sign-in and a named profile, the list is required. In the in-app configuration window, you add entries to **Model list** under **Models**.